Rafael just finished copying his `.claude/` skills, agents and hooks into a folder called `my-plugin`. Before sending it to colleagues he wants proof that every piece survived the move, and he would prefer not to install anything yet.

Claude Code's `--plugin-dir` flag loads a plugin for one session without installing it:

```bash
claude --plugin-dir ./my-plugin
```

Plugin skills and agents take the plugin name as a prefix, so Rafael checks each component under its new name. His skill that was `/deploy` now runs as `/my-plugin:deploy`. For the agent that was `reviewer`, he asks Claude to use the `my-plugin:reviewer` agent. Hooks are checked by triggering the event each one matches.

If something is missing, he can run `claude plugin validate` on the plugin's path in the shell and look at the **Errors** tab of `/plugin` in the session.